**Q: Experienced Claude Code user here. Can I auto-update one plugin marketplace but not another? And how do I get an accurate context percentage in my status line?**

Claude Code 2.0.70, released December 15, 2025, addressed both. It added an auto-update toggle for plugin marketplaces with per-marketplace control over automatic updates, so you can leave updates on for one marketplace and off for another.

For the percentage, the release added a `current_usage` field to the status line input, the data that Claude Code supplies to the status line. That field was added to enable accurate context window percentage calculations, so base your figure on `current_usage`. Both additions require version 2.0.70 or later.